Bain & Company's Claude rollout included a pilot phase, and adoption in it came quickly. In the pilot alone, more than 7,000 Bain employees were actively working with Claude within a few weeks of getting access. More than two-thirds of the pilot's participants adopted Claude for Excel. Both figures were reported in the August 25, 2026 announcement of Bain's partnership with Anthropic.